A museum's only developer, Amara, reaches Claude through Google Cloud (Anthropic managed). Her exhibit-guide agent once stored the wrong date for a painting, and she wants that old history entry emptied. She is already signed in with gcloud but cannot see where her project and workspace fit into the request.

Both belong in the URL. On Google Cloud (Anthropic managed), the beta Redact a Memory Version call is a POST with no body, authorized by a gcloud access token:

```bash
curl https://claude.googleapis.com/v1/projects/$ANTHROPIC_GOOGLE_CLOUD_PROJECT/locations/global/workspaces/$ANTHROPIC_GOOGLE_CLOUD_WORKSPACE_ID/invoke/v1/memory_stores/$MEMORY_STORE_ID/memory_versions/$MEMORY_VERSION_ID/redact \
    -X POST \
    -H 'Content-Length: 0' \
    -H 'anthropic-version: 2026-10-21' \
    -H 'anthropic-beta: agent-memory-2026-07-22' \
    -H "Authorization: Bearer $(gcloud auth application-default print-access-token)"
```

The project and workspace ID come before `/invoke`, with the location `global` between them. After it follow the memory store's `memstore_...` ID and the `memver_...` ID of the memory version, the one recorded change that Amara wants redacted.